**Worked Example: Planning a Few Days in Tokyo with the Tomorrow.io Weather MCP App**

Suppose a traveler has added the Tomorrow.io Weather MCP App from the Claude marketplace and is preparing for a trip to Tokyo. According to the app's listing, the way to use it is simply to ask in ordinary language, after which Claude renders the right widget, an interactive visual display, automatically. The listing's sample requests are "What's the weather in Tokyo?", "Compare air quality in LA and Beijing", and "Is there wildfire risk near me?"

The traveler begins with the first of those: "What's the weather in Tokyo?" Two of the app's widgets cover a single place's weather over different spans. Weather Forecast presents current conditions and a 6-day outlook, which suits packing for several days. Weather Summary offers a quick snapshot instead, with a natural-language forecast for the next 24 hours and a comparison of today against yesterday, which suits the morning of an outing.

Because the traveler has hay fever, the next question is about pollen in Tokyo. The Pollen Forecast widget is the one meant for allergy planning, and it reports levels of tree, grass, and weed pollen.

Tokyo is only one possible choice. The listing says every widget works for any location the user names and uses real-time data, supplied by Tomorrow.io's global weather intelligence platform. It presents the answer as a live widget that can be read at a glance, in place of a wall of text.